**Claude ended its turn instead of waiting. Is that a bug?**

My agent on `claude-opus-5-6` had a test run going as an async tool call on the Messages API. I assumed it must call `wait` until the run finishes, but it wrote a status update and stopped.

That response is normal. The wait tool is meant for when Claude has nothing else to do or say before a result arrives. When it does have something to say, such as a report or an answer to the user, it's free to say it and end its turn without calling any tool. The work isn't over, though. Keep your loop alive while the call is still running, and when the tests finish, send their `tool_result` in a new `user` message.